**Q: Vanguard Advisor Tools for Claude: how many tools, and what are they called?**

One. The Claude marketplace page for Vanguard Advisor Tools has a single entry under its "Tools" heading:

```
get_model_portfolios
```

Vanguard Advisor Tools is a connector that brings Vanguard's model portfolio data into Claude. Given a need to solve for a target portfolio, the connector returns detailed model portfolio data, including expense ratios, asset class, start date and portfolio characteristics. The listing also describes the connector as read-only and says that it exposes only publicly available US model data, with no client, account or personally identifiable information accessed, returned or stored.